### Writing assertions for `.Raw()` in a unit test

**Question.** I'm testing response decoding with the Anthropic Go SDK. Given `{"owners": 1, "name": null}` and an example struct with `Name`, `Owners` and `Age`, what should I expect from the `JSON` metadata?

**Answer.** Each property lands in a different state:

```go
var res Animal // illustrative response struct
json.Unmarshal([]byte(`{"owners": 1, "name": null}`), &res)

res.JSON.Owners.Valid() // true
res.JSON.Owners.Raw()   // "1"

res.JSON.Name.Valid()                // false
res.JSON.Name.Raw() == respjson.Null // true, the string "null"

res.JSON.Age.Valid()                   // false
res.JSON.Age.Raw() == respjson.Omitted // true, the string ""
```

`.Valid()` reports false for both the explicit `null` and the absent key, so it can't separate them. `.Raw()`, which returns the raw JSON value, can: `respjson.Null` marks a property sent as `null`, and `respjson.Omitted` marks one that never appeared.